Does an engineer who owns an Amazon S3 bucket need to build something that clears out expired encrypted prompts, responses, and model reasoning from Claude Platform requests? No cleanup setup is needed, because Anthropic performs the deletion. It removes an object after all of the object's contents have passed a retention period of up to 28 days, with the exception that old versions and some objects remain for longer. This is how Enterprise Frontier Safeguards (EFS), a beta feature, treats Sealed Safety Data in S3 customer-owned storage on Claude Platform.